**Will an MCP SDK tell me at runtime if my code touches something deprecated? And what happens to SDKs that stay quiet?**

A Tier 1 Model Context Protocol (MCP) SDK should. Once the revision in which a feature becomes Deprecated is released as Current, Tier 1 SDKs should emit a runtime warning when that feature is exercised. They use the language's idiomatic mechanism, for example `DeprecationWarning` in Python, `process.emitWarning` in Node.js, or a configurable logger.

The runtime warning is a "should", whereas marking the API surface as deprecated with the language's native mechanism is a "must", so the lack of a warning does not prove that a feature is Active. A Tier 1 SDK that consistently fails to surface a Deprecated feature is subject to tier relegation.